Anthropic's system card for Claude Fable 5.1 and Claude Mythos 5.1 covers two subjects: the safety evaluations and the deployment decisions for these models. Both subjects are treated for both models, so the card is as relevant to Claude Mythos 5.1, which is limited to verified organizations, as to Claude Fable 5.1. It can be read at https://www.anthropic.com/claude-fable-5-1-mythos-5-1-system-card.